**Shortest C# code that streams and hands back one `Message`**

*I'm wrapping Claude in a small method that other classes call. It should stream under the hood, but callers just want the completed reply object. How few lines can that be?*

One line does it in the Claude API C# SDK:

```csharp
Message message = await client.Messages.CreateStreaming(parameters).Aggregate();
```

Here `parameters` is your `MessageCreateParams`. `CreateStreaming` streams the request, and `.Aggregate()` gives you the final `Message` that the SDK has built, with content, tool inputs, stop reason and usage.

If a caller later wants to see events as they arrive, don't add a loop next to this line, since every pass over a stream sends a new request. Replace it with `.CollectAsync(aggregator)` and a `MessageContentAggregator`, which collects events during the loop.